**What happens to the time limit if the Claude Desktop remote server gets killed?**

*Host ran out of memory and the remote server died. What about the engines under it?*

A Claude Desktop remote server on an SSH host that is killed outright, as in your out-of-memory case, applies no time limit from then on. The limit in question is the one that normally stops the remote server and its Claude Code engines after a period with no connection from Claude Desktop.

What happens next depends on each engine's state. An idle engine under the killed server exits within seconds. An engine in the middle of a turn, meaning Claude is still working and hasn't finished responding, runs until that turn ends.